After giving her smart-home setup agent a token allowance, a developer prints `response.usage` in Python and searches it for the amount left. She finds nothing, and she wonders whether `claude-opus-5-6` received the allowance at all.

The missing figure is expected. With task budgets (beta, header `task-budgets-2026-03-13`), the countdown is a marker injected server-side throughout the conversation. It shows how many tokens remain in the current agentic loop. It updates as Claude generates thinking, tool calls and output, and as it processes tool results.

Only the model sees that marker. API responses have no remaining-budget field, the `usage` object holds no `task_budget` information, and the SDK offers no accessor for it. Her code needs only to set `output_config.task_budget`. If she wants a spending figure of her own, she can sum token usage across the requests in her loop.